**Architecture memo: running one support product on two clouds with Claude**

*Context.* A software vendor sells a support assistant and wants to deploy it on both AWS and Google Cloud. It also wants to know which of its customers each request belongs to.

*AWS deployment.* The service uses Claude Platform on AWS through the `AnthropicAWS` SDK client. Authentication is by SigV4 (AWS request signing), and short-term API keys are also supported. The deployment configuration supplies the `workspace_id` setting and a region that meets the platform's requirements.

*AWS permissions.* Access is governed by IAM, the AWS permission system. Every API capability calls for particular IAM actions. The security team builds its policy from the action names, resource ARNs (AWS resource identifiers) and policy examples at `https://platform.claude.com/docs/en/api/claude-platform-on-aws-iam-actions.md`, and revisits the policy whenever the product adopts another capability.

*Google Cloud deployment.* This side uses Claude Models on Google Cloud (Anthropic managed) through the `AnthropicGoogleCloud` client. Not every feature is supported there, so each feature on the roadmap is checked against the platform's unsupported list before it is promised to customers on both clouds.

*Attribution.* The candidate mechanism is User Profiles. Profiles support creation, updates and deletion, and the SDKs let a request be attributed to one. Documentation for the feature also includes an eligibility check showing which customers qualify for zero data retention.

*Open item.* User Profiles have rules documented for each cloud platform. Someone has to read the rules for both target platforms before the design can assume that attribution works the same way in each deployment.